**A colleague told me the HIPAA configuration kills scheduled tasks in Claude Enterprise entirely. True?**

Only partly. What matters is where the task runs. With the HIPAA configuration applied to a Claude Enterprise organization, scheduled tasks in Cowork and in the Code tab of Claude Desktop that run on the member's own computer are available. They are also covered under Anthropic's Business Associate Agreement (BAA), so they can process protected health information (PHI). Scheduled tasks that run in the cloud are not available, and no setting turns them on. One prerequisite applies to the local kind: Cowork and the Code tab are each off until an Owner enables them, and features inside them become available after that.